**Company size compared: startups, mid-market firms and enterprises in the 2026 State of AI Agents Report**

The 2026 State of AI Agents Report on claude.com broke its survey results into three groups: startups and small and medium-sized businesses (SMBs), mid-market companies, and enterprises. The table lists several questions on which the groups differed, as a percentage of respondents.

| Response | Startups & SMBs | Mid-market | Enterprises | Total |
|---|---|---|---|---|
| Intend to build research and reporting agents in next 12 months | 44% | 57% | 58% | 56% |
| Expect biggest impact in software development, next 12 months | 41% | 60% | 61% | 57% |
| Expect cost savings or reduced operating expenses, next 12 months | 31% | 27% | 40% | 32% |
| Expect higher quality or accuracy of outputs, next 12 months | 33% | 34% | 43% | 37% |
| Personalized content creation among most impactful tasks | 32% | 25% | 23% | 25% |
| Agent investment already delivered measurable financial impact | 72% | 83% | 79% | 80% |
| Agent investment expected to deliver such impact in future | 79% | 87% | 93% | 88% |

Startups and SMBs trailed on research and reporting, which was the most planned agent type overall, and on software development, the function most often expected to see the biggest impact. They led on personalized content creation.

Enterprises stood out on cost savings and output quality. The report attributes cost savings to reduced manual effort and the avoidance of expensive errors, and says enterprises are particularly positioned to capture such savings at scale.

Mid-market companies were the most likely to report financial impact already achieved, while enterprises were the most likely to expect it in the future. Across all groups, 14% were neutral and 6% disagreed that impact had already arrived.